**How do I tell which workspace a Claude API call was counted against?**

*We have several workspaces and a pile of API keys in different services. One service is getting rate limited and nobody remembers where its key belongs.*

Read the `anthropic-workspace-id` header on that service's API responses. Its value is the ID of the workspace that the API key or access token resolved to, and that is the workspace the request counted against.

Logging it next to the `anthropic-ratelimit-tokens-*` headers is useful, since those show the most restrictive limit currently in effect. If the workspace per-minute token limit has been exceeded, they contain that workspace's limit values, and `anthropic-workspace-id` identifies the workspace those values belong to.